Codebase Exploration is Phase 2 of the `/feature-dev` command in the Feature Development Plugin (anthropics/claude-plugins-official). Claude is told to launch 2-3 code-explorer agents in parallel. Each agent traces through the code comprehensively to understand abstractions, architecture and flow of control, and each targets a different aspect of the codebase, such as similar features, high-level understanding, architectural understanding or user experience. One of the example agent prompts reads:

```
Find features similar to [feature] and trace through their implementation comprehensively
```